**How large are the queue, recording and region groups of Zoom's Contact Center API?**

Thirty-five operations manage queues, seven manage regions and four manage recordings. All 46 share the path prefix `/contact_center/` and the base URL `https://api.zoom.us/v2`. These counts come from the tag index of `contact-center.md`, the Contact Center reference file shipped with the partner-built Zoom plugin for Claude in anthropics/knowledge-work-plugins. Queues is the biggest of that file's 25 tags, which together cover 278 operations.